**Steadybit connector: designing and running experiments**

The Steadybit connector lets Claude handle chaos experiments on the Steadybit platform from design through to execution. Claude can search existing experiment designs and read them. New experiments can be drafted from a plain-language description or created from the user's own templates. The connector also allows Claude to start runs and to cancel them.